**Checklist for 400 errors on a compacting message thread**

Getting 400s from a Claude message thread that uses threshold compaction (beta headers `message-threads-2026-08-12` and `compact-2026-01-12`). What should I rule out first?

*Answer:* Start with the edit. Any request that contains a `compaction` block must also include it, or the API returns a 400 error:

```json
"context_management": {
  "edits": [{ "type": "compact_20260112", "pause_after_compaction": true }]
}
```

Next, check the model. A thread request with this edit returns a 400 error on Claude Opus 4.5, Claude Sonnet 4.5, and Claude Haiku 4.5; use a supported model such as `claude-opus-5-6`. Finally, threads accept only the form with `pause_after_compaction` set to `true` and no `instructions` (`trigger` is allowed).